`~/.claude/projects/` and `~/.claude/history.jsonl` are Claude Code data paths that you can delete by hand, each at a cost. Deleting `~/.claude/projects/` takes away resume, continue, and rewind for past sessions, and it erases auto memory for every project. Deleting `~/.claude/history.jsonl`, which records the prompts you have typed, takes away up-arrow prompt recall, `Ctrl+R` history search, and `!` shell-command completion.